**Troubleshooting: custom workers on a self-hosted Claude Managed Agents server**

A worker is the process that runs an agent's tool calls for a session. These entries cover workers that run in per-session containers built from your own image.

**The agent has no repository, yet the client saw no error.**
The worker probably started without `cma-with-repositories`, the script that clones a session's repositories. When it is missing, the session proceeds with no repository and nothing is reported to the client. Confirm that the release archive's `image-build/with-repositories.sh` is installed as `/usr/local/bin/cma-with-repositories`, that `image-build/with-egress.sh` is installed as `/usr/local/bin/cma-with-egress`, and that both are executable. The second script points the session's tools at the egress gateway, if the server runs one. Then check the start command:

```text
cma-with-egress cma-with-repositories ant beta:worker run ...
```

Images that start through the archive's `kubernetes/sandbox/worker.sh` need no manual prefix, because that script adds it.

**The container can't contact the server.**
Inspect `ANTHROPIC_BASE_URL` inside the container. A value of `http://127.0.0.1:8400`, often copied from a quickstart terminal, is unreachable from there. Replace it with a server address that the container can reach.

**An SDK worker executes tool calls without waiting for approval.**
The worker was built on an earlier SDK version, which runs each tool call the moment it arrives. Rebuild on the latest SDK version. Its worker holds a call that needs approval until approval comes, and it never executes a call that a policy denies.